**Q: My app runs in two Claude Console workspaces. Am I stuck with one key per workspace?**

No. The key type that calls Claude in a Claude Console organization is the Developer API key, and it can work in a single workspace or in several. Workspaces are the divisions of the organization, such as one per team or environment. Each individual request still runs in exactly one workspace, even when the key behind it works in more than one.

Calling Claude is what a Developer API key is for. Managing the organization itself is the job of a different credential, the Console Admin API key, which only admins create.